The gotchas file of the hiring-screener skill, in Anthropic's small-business plugin, explains why Claude should not create a new hire's payroll record automatically. It says that pay rate, classification and start date have legal and tax consequences. Classification covers questions such as employee versus contractor and exempt versus non-exempt. In the file's words, "A misclassification found six months later is expensive, and nobody remembers who typed it." This is the stated reason the skill has Claude confirm each value with the business owner before any handoff.